The Git host at a small brewery-software shop runs on modest hardware, and it slows to a crawl whenever many agent sessions fetch at the same moment. The developer has been staggering session starts by hand to spare it.

Self-hosted Claude Managed Agents offers a direct control. `git.max_concurrent_transfers` (`CMA_GIT__MAX_CONCURRENT_TRANSFERS`) is the largest number of Git requests that one server carries at once. Its default is `32`, and the lowest accepted value is `1`, so the shop might try something like `8`.

The figure applies to each server, which matters when several are running: with two servers set to `8`, each carries up to eight requests. The setting counts simultaneous requests, not bytes. Volume is handled separately, by `git.max_push_bytes` for one push and `git.max_session_transfer_bytes` for one session's traffic.